A father learns that his daughter received the worksheet with extra supports in Tuesday's reading lesson. He asks her teacher whether she has now been placed in a low group for the year.

If the lesson plan follows Anthropic's `k12-lesson-differentiation` skill, the placement is meant to be temporary. Rule R5 of the skill's ELA reference requires flexible-grouping language in the teacher plan of every differentiated lesson. That language ties tier assignments (below, at or above grade level) to the evidence from this particular lesson, and it states explicitly that assignments can be revised based on formative check results. A formative check is a concrete mid-lesson or end-of-lesson prompt that gauges readiness, such as a tiered exit ticket.

The rule rejects static reading-level tracks outright. The teacher can point to the grouping language in her plan and explain that the daughter's exit ticket results can change which tier she is assigned.